**`vault_ids` is create-only**

`vault_ids` attaches vault IDs, which are references to MCP credentials, to a Claude Managed Agents session. The field is accepted only in the request that creates the session. An update request that sets `vault_ids` on an existing session is rejected. This differs from `title`, `metadata` and the session-local `agent.tools` and `agent.mcp_servers`, all of which an update can override after creation.